**Isn't 403 the right code for an over-budget user?**

*I've always returned 403 when someone isn't allowed to continue. Any reason not to do that when our LLM gateway blocks a Claude Desktop user for overspending?*

There is: a `403` sends the user after the wrong problem. For `401` or `403`, the Code tab of Claude Desktop shows a card about credentials, sign-in, or permissions. For a `400`, Code normally shows **Invalid request**.

With any of `429`, `401`, `403` or `400` at a spend limit, users can see a general error or a card about some other issue, and Code's card can hide or drop the message your gateway wrote. Return `402` instead, which displays your message to the user.